**Two Kinds of Claude Code Use at Ramp: Code Work and Data Questions**

Anthropic's customer story on Ramp, a financial operations platform, shows Claude Code serving two different groups. Zack Field, Engineer at Ramp, described the breadth: "We're seeing usage across product, design, data teams, and definitely engineering."

| | Code work | Data questions |
|---|---|---|
| Who uses it | Engineers | Team members across Ramp, including non-technical staff in sales, risk, accounting, finance and recruiting |
| What Claude Code works with | Ramp's codebase and project management systems | Ramp's Snowflake data warehouse |
| What the work starts from | Ticket context pulled from the project management system | Natural language |
| What comes out | Implemented solutions and generated documentation | Insights from company data |
| What is no longer needed | Manual information transfers | Complex queries and specialized coding knowledge |

On the engineering side, ticket-to-code automation links project management systems directly to Claude Code. The tool pulls the ticket's context, understands the requirements and implements a solution. Claude Code also generates comprehensive documentation automatically across the codebase, with consistent, contextual information meant to help both current and future development.

On the data side, Field called the use cases "particularly interesting" because team members could interact with the Snowflake warehouse in natural language instead of writing complex queries. According to Anthropic's story, this interface let staff outside technical roles extract valuable insights directly from company data without knowing how to code.